**An improvement that repeats, on an eval too small to split**

A developer changes a Claude app, re-runs a small eval several times per prompt, and sees the gain persist across those repetitions. That counts as real evidence. It still cannot be published as a result, since all cases were scored each round and none were kept aside, while a few chosen failure transcripts guided the edits. The same limit applies to ranking-style metrics that break apart within a slice. Reports label such per-round scores directional.